**Quickstart stack is up. What URL and key?**

*Self-hosted Claude Managed Agents, quickstart stack. What values does my client need?*

The server's address is `http://127.0.0.1:8400`, and the server API key is stored in your `.env` file as `CMA_SERVER__API_KEY`. Change to the directory containing that file, then export both values:

```bash
export ANTHROPIC_BASE_URL=http://127.0.0.1:8400
export ANTHROPIC_API_KEY=$(grep '^CMA_SERVER__API_KEY=' .env | cut -d= -f2)
```

The second line finds the key's entry in `.env` and keeps the value after the equals sign. The official SDK and the `ant` CLI pick up both variables.

A Kubernetes deployment uses the same two variables, set for that deployment. There you must also leave the port-forward running.